**I'm running a dozen commands in a row against the same MCP server while I debug, and I'd love to keep one connection open and just refer to it by name. Is there a tool for that?**

Use `mcpdo`. It is a connection client that the MCP Inspector package, `@modelcontextprotocol/inspector`, installs alongside its web, CLI, and TUI clients. With `mcpdo` you connect to the Model Context Protocol server once, the connection stays open, and you then run many commands against that named connection. It is built on the same shared core as the three main Inspector clients. One caveat applies: `mcpdo` is experimental. It is also one of the places from which the Inspector's load tests can be run, along with the web client and the CLI.